**User-created skills and Skill and plugin security scanning**

**User-created skills** and **Skill and plugin security scanning** are two Claude Enterprise settings in **Organization settings > Plugins & skills > Policy**. Skills migrate from Claude Desktop on a cloud provider only with both turned on. Plugins and plugin marketplaces need just **User-created skills**. An organization that uses custom roles also gives those roles the skills permissions in **Organization settings > Roles**. Turn these on as part of preparing for the migration.